**A teammate says six minutes is always enough waiting before swapping the sample server API key on Kubernetes. We run self-hosted Claude Managed Agents 0.15.0.**

Six minutes is the default only on later releases. The rule is 1 minute longer than `sandbox.idleTimeout` after you stop clients and your own workers, so sandboxes can save their memory store files. On 0.15.0 or earlier the default wait is 31 minutes.

Then edit just `CMA_SERVER__API_KEY` in the `cma-server-keys` Secret, which is `cma-onprem-server` if your objects have the earlier names. Leave the rest untouched, because your encryption key lives in that Secret too. Save the server logs, scale the server's Deployment to zero, and scale it back up once its pods are gone.